**`/schedule` with a natural-language time**

`/schedule` in the Claude Code CLI creates a one-off cloud scheduled task, meaning a task that runs a single time, when you describe the moment in ordinary language:

```text
/schedule tomorrow at 9am, summarize yesterday's merged PRs
```

```text
/schedule in 2 weeks, open a cleanup PR that removes the feature flag
```

Claude works out the phrase relative to the current time. Before saving, it confirms the absolute timestamp. Cloud scheduled tasks in Claude Code are in research preview.